A travel planning assistant answers from three inputs at once: typed trip notes, a hotel brochure in PDF form and an itinerary split into stops. Its link builder expects page numbers everywhere and crashes on some references.

One response from the Claude Messages API can mix citation types, since each citation's location format follows the kind of document it points to:

| Document | Citation `type` | Location fields |
| --- | --- | --- |
| Plain text | `char_location` | `start_char_index`, `end_char_index` |
| PDF | `page_location` | `start_page_number`, `end_page_number` |
| Custom content (developer-supplied text blocks) | `content_block_location` | `start_block_index`, `end_block_index` |

The fix is to branch on each citation's `type` before reading its location. A claim from the notes yields a character range, one from the brochure yields pages, and one from the itinerary yields block positions. Character and block indices start at 0, and page numbers start at 1.